**Q: If my request hook blocks a call, Anthropic learns nothing about it, correct?**

Not quite. In Claude Code's self-hosted Agent Proxy, a request hook lets you keep the proxy from sending a whole request to Anthropic: a request that the hook blocks or answers itself isn't sent. The hook runs for hosts other than `api.anthropic.com`, so it doesn't apply to requests to that host.

Two things can still get through by way of the session. What the hook returns can appear in the session's transcript, which reaches Anthropic. And what Claude writes in the session, such as the command that made the request, still reaches Anthropic even when the request itself was blocked.